# Troubleshooting: Claude Cowork doesn't seem to remember earlier work

**Symptom.** A new Claude Cowork task opens without the decisions you reached last week, or Claude repeats a style habit that you have already corrected several times.

**Check whether the task ran inside a project.** A project is a Cowork workspace for one stream of work. Any session outside a project starts fresh. It has your global instructions, the standing brief that applies to every session. If the task runs remotely and memory is on, it also has what Claude remembers on its own.

**Don't count on automatic memory alone.** Claude does remember things from conversations by itself while memory is switched on, and Cowork tasks benefit from this when they run remotely. The context that dependably moves from task to task, however, is the kind you set up deliberately: global instructions and projects.

**Fix for missing facts about the work.** Hold the conversations about that work inside a project. Project memory is what Claude learns from the conversations in the project. It accumulates as you work, and you don't write it yourself. The next task in the project then opens with the client's situation, last week's decisions and the open items already in hand.

**Fix for a repeated correction.** A remark that you keep making, for instance "don't use Oxford commas" or "share the bottom line up front in your responses", is a good candidate for your global instructions. That brief can begin as a few sentences and grow as such corrections turn up.